The database migration example in Agent Skill authoring shows low freedom, where Claude is handed one specific script:

````markdown
## Database migration

Run exactly this script:

```bash
python scripts/migrate.py --verify --backup
```

Do not modify the command or add additional flags.
````

The task resembles a narrow bridge with cliffs on both sides, where only one way forward is safe, so the Skill supplies guardrails and exact instructions. This style fits whenever consistency is critical or a specific sequence must be followed.